Midway through wedding season, the owner of a bakery that makes tiered cakes has Pinterest ads already running. She wants to see the results, shift some spending, adjust the search terms she targets, and change who sees the ads. Her question is whether Claude can help with this upkeep, or only with making new ads.

The Pinterest Ads by Markifact plugin for Claude covers ongoing management as well. According to its listing in the Claude marketplace, Markifact's Pinterest Ads MCP manages four things: budgets, keywords, audiences and promotions. It also pulls reports. She could pull a report first, then ask for changes to her budgets, keywords and audiences based on what it shows.

The listing adds that every change waits for the user's approval. A new budget or a revised keyword list would wait until she approves it.